Andrew Qu, Chief of Software at Vercel, hopes that many current skills eventually become obsolete. A React best practices skill today covers using `useEffect` correctly and refactoring a component to prevent waterfalls. Qu predicts that such advice will be baked into future models' preferences and that the skills people write will grow more complex. He calls the current ones almost primitives, to be composed into fuller experiences, and likens the shift to going from JavaScript and jQuery to React to Next.js.